**Comparison: `setup.sh` and the Terraform module for Claude Gateway on Google Cloud**

The `examples/gateway/gcp/` directory of anthropics/claude-code offers two ways to provision Claude Gateway. `setup.sh` scripts the GCP walkthrough end to end through `gcloud`. The `terraform/` directory is its Terraform equivalent, with which end-users provision and manage the gateway on Cloud Run by running `terraform apply`. Both are working examples meant to be adapted, and neither is a supported production deployment.

**Scope.** The Terraform module covers the same ground as the script, walkthrough §1–7. It goes from APIs to the service account and IAM, the Artifact Registry repo, the VPC with Private Services Access, private-IP Cloud SQL (PostgreSQL 16), secrets, and finally Cloud Run with Direct VPC egress.

**Inputs and layout.** The defaults in `variables.tf`, which holds all inputs, match those of `setup.sh`. Users copy `terraform.tfvars.example` to `terraform.tfvars` and edit it. Resources live in `main.tf`, `versions.tf` pins the google and random providers, and `outputs.tf` reports the service URL, OAuth redirect URI, service account and DB info.

**The binary.** The image needs the public Claude Code linux-x64 release binary, which includes the `gateway` subcommand and which the Dockerfile picks up at `gcp/claude`. On the Terraform path the user downloads it from `https://downloads.claude.ai/claude-code-releases`, reads the version from `/latest`, checks its sha256 against the release's `manifest.json` and deletes it on a mismatch. `setup.sh` §3 automates the same download-and-verify.

**State.** Terraform keeps state, and that state holds secrets, so it must never be committed. Shared use calls for a remote backend.